Priya runs IT at a logistics firm on a Claude Enterprise plan. Her dispatcher, Tom, has a seat assigned through Google Workspace, and his Google sign-in succeeds, yet Claude does not let him into the company's organization. Tom has two addresses in Google: a primary email and a shorter alias.

This pattern points to an email mismatch between SCIM and SSO. SCIM auto-provisioning is how Google Workspace creates seats in Claude, and SAML single sign-on (SSO) is how people log in. Claude uses email as the primary identifier to match an SSO login to a provisioned seat, and it requires an exact string match. Google Workspace can send one email value through SCIM and a different one through SAML, especially for people with aliases. An alias and a primary email are different strings, so Claude cannot match them and Tom's access is blocked.